A compaction summary in a Claude API conversation with async tools leaves two items that should stay untouched afterwards: any call that was still running at that point, and that call's latest result before it. Async tools are slow tool calls answered right away with `status: "running"`. Dropping or editing either item can fail the preserved-thinking prefix check, and what happens after such a failure depends on the model.